The Create a Memory Store endpoint (`POST /anthropic/v1/memory_stores`) in the Claude API beta on Amazon Bedrock has one required body parameter, `name`. The other three body parameters, `backend`, `description` and `metadata`, are optional. Two headers are optional as well: `anthropic-version`, a string, and `anthropic-beta`, an array. The smallest body for a Managed Agents memory store, a named container for agent memories, therefore looks like this:

```json
{
  "name": "User Preferences"
}
```